**Q: Can you walk me through an example? Forty customers, non-promptable offering, Claude Platform, and three of them hold their own safety data and review their own Safety Cases. What does EFS require?**

All forty can be served with Enterprise Frontier Safeguards (EFS), because on Claude Platform a non-promptable offering can serve all of its end customers (your own customers who receive EFS). The three who store their own safety data and review their own Safety Cases are the exception group: they must be eligible, and each needs a separate user profile.

The other thirty-seven can be covered by one shared user profile marked as non-promptable, which makes four profiles in total. A restriction or ban on the shared one would affect all thirty-seven. On a cloud platform, including Claude Platform on AWS, ask your account team which requirements apply before creating profiles.